Going from a creative brief to a finished asset in hours instead of days is the result that Anthropic's Runway case study credits to pairing Claude with Runway's own creative know-how. A single conversation in Runway Agent directs more than 60 media models. Underneath is a system that uses what Runway's creative experts know to select a model and a prompt for each shot, with Claude doing the reasoning. That same system supports a second core product, Runway Ads.